At-the-money (ATM) volatility for every tenor, the 25-delta risk reversal and the 25-delta butterfly are the measures pulled from a volatility surface once it has been generated for an underlying. The same three are taken whether the surface came from the FX tool or from the tool for equities, indices and futures. This list defines what the LSEG Financial Analytics Plugin's `/analyze-option-vol` command reads off the surface.